**Q: OTLP spans from my agent into Confident AI. Does the DeepEval plugin for Claude cover that?**

It does, through the `deepeval-otel` skill. According to the DeepEval plugin's listing in the Claude marketplace, this skill exports raw OpenTelemetry traces from an AI application to Confident AI's Observatory. It is meant to trigger when a user wants to send OpenTelemetry or OTLP traces or spans from applications such as an LLM app, an agent, or a RAG pipeline, so an agent emitting OTLP spans matches the case. The same plugin has a separate skill, `deepeval-tracing`, for DeepEval's native tracing, but raw OpenTelemetry export is the job of `deepeval-otel`.